**We edited a Bundle's repositories earlier and running sessions eventually caught up, so I assume Claude Tag plugin changes work the same way?**

Don't assume that. A repository update does reach running sessions, though not immediately, but plugins follow a different rule. After Update Bundle Plugins, the new list is used by sessions that start afterward. A session that was already running won't gain a plugin you added, and it might hold on to one you removed.

To verify either kind of plugin change, look at a session started after the update, and don't count a removal as having cut off sessions still in progress. The Claude Tag API is in beta, for Claude Enterprise organizations only.